**`default_config` governs MCP tools whose entries are misnamed**

`default_config` (Java and PHP: `defaultConfig`; C# and Go: `DefaultConfig`) holds a toolset's default settings. In Claude Managed Agents on Amazon Bedrock (beta), an MCP tool follows it unless a `configs` entry has the tool's exact name from the AgentCore Gateway's tool list. An entry named `search_tickets` would not apply to a tool listed as `tickets___search_tickets`. The misnamed entry still shows when the agent is read back.